**If I copy the axios logging setup from the Zoom plugin, failed Zoom API calls should still reach my own catch blocks, shouldn't they?**

They will. In the testing guide of the Zoom plugin, a partner-built Claude plugin in Anthropic's knowledge-work-plugins repository, the response interceptor (code that axios runs on each response) has an error handler that logs and then rethrows. It is the second argument to `axios.interceptors.response.use`:

```javascript
error => {
  console.error(`<- ${error.response?.status} ${error.config?.url}`);
  console.error('Error:', error.response?.data);
  throw error;
}
```

Three values are logged: the status from `error.response?.status`, the URL from `error.config?.url`, and the error body from `error.response?.data`. The final `throw error` passes the failure on rather than swallowing it.